**Q: I'm new to equity research and trying Anthropic's initiating-coverage skill. When it studies what makes an industry grow, how far ahead does it look, and what else does it gather?**

The forward view covers the next 3-5 years. Within the industry analysis of Task 1 (Company Research), the initiating-coverage skill in Anthropic's financial-services repository lists four items under growth drivers. One looks backward: the historical market growth rate. One looks forward: the projected growth rate over the next 3-5 years. The remaining two explain the movement, namely the key trends that are accelerating or decelerating growth and the technology changes affecting the industry. Trends that slow the market belong in the analysis as much as trends that speed it up.